**Q: Why is our session's list cost higher than the budget cap we set?**

With async tools in Claude Managed Agents (beta), the cap of a session budget stops new calls from running, but work in flight can go on. Open scripts and their open calls can continue, and they add to the list cost until they end. A call that you allow at the cap still runs, too.

One exception involves MCP Tasks, the long-running calls that an MCP server can run. If the only calls running on a thread are MCP Tasks, the server cancels them and ends their scripts. It also closes those scripts' open calls, even calls that wait on you.